Metrics and monitors in Datadog are covered from Claude by four listed tools. Monitors have just one, the search tool `search_datadog_monitors`. Metrics have three: the search tool `search_datadog_metrics`, plus `get_datadog_metric` and `get_datadog_metric_context`. These belong to the Datadog connector, the Claude marketplace integration for analyzing, investigating and acting on Datadog telemetry through natural language.